While tagging cloud costs by vendor, an engineer at a solar-installation quoting tool gets stuck on one item. His company runs self-hosted Claude Managed Agents with automatic session reviews, and he can't tell whose invoice those reviews will land on.

The reviews belong to risk detection, and their cost follows the route of the model calls. Every review is a call to Claude Haiku 5.5, sent through the inference provider that the server uses. That provider bills the company for the calls. The engineer should tag risk detection spend under the inference provider and look for it as Claude Haiku 5.5 usage there. For a figure tied to a single check, an administrator can read the last completed check's cost on the **Risk detection** page.